**Aikido Security for Claude Code: what it scans and how it repairs code**

Aikido Security is a plugin for Claude Code, listed in the Claude plugin marketplace, that adds security scanning to a coding session. The scanning is powered by the Aikido MCP server. MCP stands for Model Context Protocol, through which Claude connects to outside tools.

The plugin looks for three kinds of problem in code that the user writes or modifies. The first is SAST vulnerabilities, meaning weaknesses found by static application security testing, which examines code without running it. The second is exposed secrets. The third is misconfigurations in Infrastructure-as-Code (IaC), the practice of defining infrastructure in files. According to its marketplace listing, the plugin scans files in real time and guides Claude to fix issues before they ship.

Its scope follows the session. The plugin automatically identifies the files that were generated or changed while the user worked, and it runs a full security scan on them. A single request can cover up to 50 files.

Results come back as findings, and every finding carries four pieces of information: a title, a severity, a location and line numbers.

Detection leads into a repair cycle. When vulnerabilities turn up, the plugin applies remediation guidance and then scans again to check the result. It repeats this fix-and-rescan step up to three times, until the code is clean.